**My Electron app calls the Zoom Meeting SDK's audio controls right at startup and nothing seems to happen. Why would call order cause that?**

The Zoom plugin for Claude addresses this in its Electron Meeting SDK lifecycle guidance: "Controller operations before successful auth or join usually fail or no-op." A no-op is a call that has no effect. Controllers here are the meeting controllers for areas such as audio, video, participants, chat and share. The plugin says "usually", so it describes the typical outcome of an early call. In its recommended sequence, the app initializes the SDK, authenticates with an SDK JWT, configures settings and joins or starts the meeting before it binds meeting controllers and applies their actions.